**Q: I call `create()` in the Anthropic Python SDK today. What do I change to print text as it comes in?**

Switch to `client.messages.stream()`, which streams the request instead of returning the whole reply at once. Here `request` is a dictionary of your request's parameters:

```python
with client.messages.stream(**request) as stream:
    for text in stream.text_stream:
        print(text, end="", flush=True)
    message = stream.get_final_message()
```

The loop over `stream.text_stream` hands you each piece of text as the Claude API sends it, so you can show it immediately. After the loop, `stream.get_final_message()` gives you the final message. If thinking is on and its `display` field is left at the default `"omitted"`, nothing reaches the screen until the model finishes thinking, even with streaming.